A risk consultant starts each day by asking which events are drawing heavy betting. He also suspects that some large positions are easy to miss because they were bought a little at a time, and he wants a view of extreme, unlikely outcomes.

The market data in the Polywhaler plugin for Claude addresses each concern. Events can be ranked by whale volume, meaning the volume of large trades, or by their buys with high trade scores, the 0 to 100 score that Polywhaler gives to a Polymarket buy. For his suspicion about gradual buying, the plugin lists positions built from many smaller fills. For unlikely outcomes, it includes the Black Swan tail-risk radar.

Two more items complete the market data: Polymarket's crypto price markets and The Prophet's daily briefings. With the plugin connected, he can ask Claude for any of these by name.